Before an app can connect to the signaling WebSocket of Zoom RTMS, Zoom's WebSocket protocol for media data, it needs `server_urls` and an HMAC-SHA256 signature built with the stream ID plus `meeting_uuid` or `session_id`. The Zoom Plugin in Anthropic's knowledge-work-plugins repository says these values arrive in the webhook that starts the whole flow. Depending on the product, that webhook is `meeting.rtms_started`, `webinar.rtms_started` or `session.rtms_started`.